**Q: If my client stops resending the history, Anthropic must be saving the conversation to disk between turns, right?**

No. With message threads, the Messages API feature that lets an agent send only its new messages each turn, Anthropic says it holds each thread in memory between turns. The thread is encrypted there and is not written to disk. A thread is the conversation that your first request starts when you use the `thread` parameter, and it does not stay in memory indefinitely: it expires 5 minutes after its last request. Anthropic described this handling when it announced the public beta on November 2, 2026.